A staff engineer's instruction file for her review assistant has grown into a long list of naming rules, and the assistant still stumbles whenever a case isn't on the list. She asks how to write it differently.

The Warp team's advice for self-improving skills, the files that hold an agent's knowledge outside its prompt, starts with writing principles, not rules. "Construct the skill as though you're instructing a smart person, not like you're programming a computer," says Warp founder Zach Lloyd in an August 26, 2026 article on claude.com. In his view a direction like "Look for repeated code" guides the agent better than exhaustive variable naming rules. The team also says to explain the why. Giving the rationale behind a rule lets the agent reason about the problem instead of following rigid instructions, which allows it to generalize better.